A web developer gave her Claude Code session a second folder of shared assets as an additional working directory. She assumes it gets exactly the same delete protection as the main project folder.

It gets a narrower version. Claude Code protects critical paths from `rm` and `rmdir`, and the main working directory and its parents are always on that list. Additional working directories and their parents count only when the removal is a glob under one of them:

```bash
rm -rf <dir>/*   # glob under the directory: treated as a critical path
rm -rf <dir>     # the directory itself: doesn't trigger this check
```

An allow rule can't approve the first form. The second doesn't trigger this check, so she can't count on it to stop the folder's removal. A matching deny rule would block that command, though an installed mod can still approve some such calls.